Omar administers Slack for a logistics firm and wants to label Claude's activity there by what triggered it. In the legacy Claude Enterprise report `GET /v1/organizations/analytics/user_usage_report` (scope `read:analytics`), the field `claude_tag_category` gives the spend category for Claude Tag, which is Claude in Slack. It is populated only with `group_by[]=claude_tag_category` and is null for usage that is not Claude Tag.

The categories are `engaged` (a person addressed Claude in a channel or thread), `proactive` (Claude responded without being addressed), `scheduled` (a scheduled routine ran), `monitoring` (Claude watching a channel it was asked to monitor) and `dm` (direct messages with Claude). New categories may be added, so his code should tolerate unknown values. This per-user report leaves out Claude Tag usage in Slack channels and includes one-to-one direct messages only for members with a connected Claude account. New integrations use `GET /v1/organizations/analytics/usage`.